A DevOps engineer's pipeline calls `claude -p` in several jobs and judges each by its exit code. When a runner's disk filled up, some jobs failed while a streaming job passed, though all of them logged a `Claude Code could not save` error on stderr.

That difference is expected in Claude Code. When a non-interactive `claude -p` run can't save everything because the disk is full or the disk quota is used up, the exit code depends on the case:

- With text or `json` output format, the run exits with code 1.
- When the message names `output sent to a file`, the run exits with code 1.
- Other `stream-json` runs keep their usual exit code.

For those other `stream-json` jobs, the exit code doesn't reveal the failed save, so the engineer added a check for the stderr line.